**Q: I'm already linking the Zoom Video SDK library in my Linux CMake project, but the link step still fails on missing Qt symbols. Which libraries do I need to add?**

Add five Qt5 libraries next to `videosdk`: `Qt5Core`, `Qt5Gui`, `Qt5Network`, `Qt5Qml` and `Qt5Quick`. That is the solution given for missing Qt symbols in the Zoom plugin, a partner-built Claude plugin in Anthropic's knowledge-work-plugins repository, whose Video SDK for Linux build-errors guide files the problem under linker errors. The SDK library and the Qt5 libraries all go in one `target_link_libraries` call:

```cmake
target_link_libraries(${PROJECT_NAME}
    videosdk
    Qt5Core Qt5Gui Qt5Network Qt5Qml Qt5Quick
)
```